How long should a used-car auction's inspection agent pause while its damage-estimate job runs? The developer hard-coded ten minutes and now wants a proper rule.

With async tools on the Claude Messages API, the application holds a `wait` call (leaves it unanswered) until the first of three events: a running call has a result to send, the user sends a message, or the time limit passes.

The limit is the smaller of two values. One is `max_wait_seconds` in the tool entry, and the other is `timeout_seconds` in the call's input:

```json
{ "type": "wait_20261101", "name": "wait", "max_wait_seconds": 600 }
```

```json
{ "type": "tool_use", "id": "toolu_02", "name": "wait", "input": { "timeout_seconds": 120 } }
```

Here the limit is 120 seconds. The API enforces neither value, so the application runs the timer. Both are optional. With neither set, there's no limit, so consider adding one of your own.